**Keeping skill description results comparable across iterations**

Scores from successive revisions of an Agent Skill's `description` stay comparable when the division between train and validation queries remains unchanged. The division should come from a random shuffle, and each side should receive its proportional share of queries that should trigger the skill and queries that should not, so the positives never land all in one set. Authors who use an eval script can store the two sets as `train_queries.json` and `validation_queries.json` and run it once per file.